**Cloud session failures on older Claude Code versions**

A cloud session that would not start because the server delivered a `--mcp-config` matches the behavior of Claude Code versions earlier than v2.1.239. A Claude Tag session that lost its Slack tools, whether at startup or on a mid-session MCP update, matches versions earlier than v2.1.268. Each of these effects occurred with the managed setting `disableSideloadFlags` turned on, which in later versions starts the cloud session and exempts those Slack tools.